Anthropic's 2026 Agentic Coding Trends Report sorts its eight predicted trends into three categories. Foundation trends are those Anthropic believes will reshape how development work happens. Capability trends look to expand what agents can accomplish. Impact trends are those Anthropic anticipates will affect business outcomes and organizational structures.